Empty entries keep appearing in a recruiting tool's résumé folder. Fatima, who develops its Claude connector, sees that some calls describe a file by name and size but bring no bytes, and her tool runs anyway.

The experimental MCP extension `io.modelcontextprotocol/files`, which powers Claude's file transfers, has a set response for this. The server returns error `-32021` and doesn't run the tool when all of these hold: the server advertises `upload`, the call doesn't declare `upload` in `params._meta`, and a file argument (a tool argument that takes a user's file) has a `size` above 0 and no `data`. The `data` field is where the extension puts a file's bytes in the call itself. Claude doesn't send `data` in a call that declares `upload`, so its absence there is normal, and Fatima's server responds with an upload target instead.